The built-in browser of Claude Desktop on third-party (3P) comes with a site control for admins: they can choose which sites Claude may open. Anthropic stated this in its Claude changelog on Sep 17, 2026, in the entry announcing the browser for Cowork and Code sessions. Claude Desktop on third-party (3P) sends model inference through a provider that the organization configures.